Before starting his novel's second draft, Tobiasz decides he would rather his upcoming brainstorming with Claude Pro not become training material. His workaround so far has been to keep his prompts short and vague, which makes the replies less useful to him.

A setting addresses this directly. On consumer plans such as Claude Free, Pro and Max, the model training setting is the "Help Improve Claude" toggle under Settings > Privacy. Once Tobiasz turns it off, Anthropic does not use any new chats or coding sessions he has with Claude for future model training.

One exception remains. If Anthropic's safety classifiers flag a conversation, it may still be used to improve internal trust and safety models, detect harmful content, enforce Anthropic's policies, or advance its safety research.